Picking the wrong leak procedure for a research preview MCP tunnel in claude.ai matters, because one procedure archives the tunnel permanently. An Owner who opens the tunnel's page from **Organization settings > Tunnels** may see a **Beta** badge, but that badge isn't the basis for the choice. To select the right steps after a credential leaks, go by the banner on the page or the token that it shows.